Halfway through filling in a key policy, a developer at a video game studio finds a blank he can't complete. He wants the studio's internal dialogue-drafting tool to encrypt with a key that the studio controls, but the sample policy asks for an identifier belonging to a workspace he hasn't made yet.

He has the steps out of order. For Enterprise Frontier Safeguards (EFS, in beta) on Claude Platform on AWS, using your own key means using a customer-managed key, and the sample key policy needs the workspace's compartment ID. The sequence that works is:

1. Create the workspace, so that its compartment ID exists.
2. Create the customer-managed key in AWS KMS, in the same region as the workspace.
3. Register the key with Anthropic under **Encryption keys**, on the Data retention page of the Claude Console with **Organization** selected.

The key is optional for EFS. Without it, the workspace uses an Anthropic-managed key.